Data that comes from an app linked to Claude is not used to train Anthropic's models, according to Anthropic, and the linked app has no view of the person's other Claude conversations. The link can also be removed whenever the person wants. Anthropic set out these terms on April 23, 2026 for connectors in the Claude apps, where connecting a service means letting Claude access it on the person's behalf.